**Q: Zoom Scribe is returning code 124. I assume that's a flaky network or proxy issue and I should look there?**

No. The Scribe troubleshooting guide in the Zoom plugin from anthropics/knowledge-work-plugins says this response should be treated as a real upstream auth failure, not a transport problem:

```json
{"code":124,"message":"Invalid Access token"}
```

Put your effort into the credentials rather than the network path. For Zoom AI Services Scribe authentication failures, the guide names three things to check: the `iss` value in your JWT, the `exp` window that governs when the token expires, and the current credential labels in the portal. Those checks line up with causes such as an expired token or the wrong credential pair.